**I'd love to capture each audience member's audio separately during our Zoom webinars. Can RTMS give me that?**

Don't count on it. The zoom-rtms skill in the partner-built Zoom plugin (anthropics/knowledge-work-plugins) warns that when Zoom Realtime Media Streams (RTMS) is used with Zoom Webinars, only panelist streams are confirmed available. About the audience it says: "Attendee streams may not be individual."

The skill's wording is a caution rather than a flat ruling, so per-attendee streams are unconfirmed rather than declared impossible. A webinar integration designed around panelist media rests on what the skill confirms, while one that depends on a separate stream for every attendee rests on something it does not confirm.